**Q: We only run Claude Approvals in observe mode, and our usage credits are switched off, so it can't be costing us anything. Correct?**

Neither one protects you. Claude Approvals, the GitHub pull request check configured in `.claude/approvals.yml`, bills your organization's usage credits for the model runs that a policy starts. Observe mode, where the check only shows what the policy would decide, is billed too. Billing can also start, and continues, while usage credits are turned off.

To keep any policy file from starting billing, have an Owner or a Claude Ship admin turn off Approvals for the whole organization. Code Review then runs by its own settings, and those reviews are billed.